A ceramicist has exactly one photo of a mug and wants a short video from it. With only one picture to supply, he assumes the model built for a single image must be the simpler choice.

The QuickDesign skill in the anthropics/claude-plugins-community repository disagrees. Its card for `seedance-2.0-i2v` (Seedance 2.0 Image-to-Video) says there is no scenario where i2v is "simpler" enough to justify silently picking it over `seedance-2.0-r2v` (Seedance 2.0 reference-to-video, R2V).

The reason given is that R2V accepts a single `--reference-image` cleanly. From the user's perspective that flag works exactly like the `--image` flag of i2v. The ceramicist's one photo can therefore go to R2V through `--reference-image`. According to the skill, R2V also keeps the `@Image1` reference grammar, repeatable reference images and `--reference-audio` voice continuity, all of which i2v gives up.